Priya manages a yoga studio, and on the morning she checks her finances her accounting tool sends back nothing. She needs to know whether a blank means a real gap or a connection hiccup. In Anthropic's small-business plugin, the business-pulse skill, which produces a business briefing called the pulse, tells Claude how to handle an empty response or an error from QuickBooks. Claude keeps the Cash section header and marks it unavailable, then records the cause in the appendix:

```
Claude: [QuickBooks returns empty response or error]
        → Cash section header present with: "n/a — QuickBooks unavailable (sync error or auth required)"
        → "Sources unavailable: QuickBooks — returned empty response" in appendix
```

With the gap stated explicitly, Priya can decide whether to reconnect QuickBooks or proceed with a partial pulse.